A cease-and-desist letter that leans on adjectives gives away that its facts are thin, according to the reasoning of Anthropic's ip-legal plugin in the claude-for-legal repository. What the plugin wants in the letter instead is dates, URLs, registration numbers and samples. Its `cease-desist` skill gives Claude this instruction for the drafting step of send mode, under the rule named "Specificity over adjectives."